**I'm new to Zoom bots. What kind of token should mine use to get into external meetings, and why does the example keep retrying the join?**

Use an OBF token, says the Zoom plugin's Linux transcription bot guide. It is the token the guide prescribes for a Meeting SDK bot joining external Zoom meetings, and it comes from the Zoom REST API:

```bash
curl -X POST "https://api.zoom.us/v2/users/{userId}/token?type=obf&ttl=7200" \
  -H "Authorization: Bearer YOUR_ACCESS_TOKEN"
```

OBF tokens carry a condition: they require the owner to be present. That requirement is the reason the guide gives for implementing retry logic around the meeting join. Its example function, `joinMeetingWithRetry`, defaults to `max_attempts = 5` and `retry_interval_ms = 60000`, sleeps between attempts, and returns false once every attempt has failed.